Terraform state and plan output hold the configuration in plain text when the Anthropic Terraform provider is used. That includes system prompts, tool schemas, memory content, and inline skill files. Both state and plans therefore need protection as sensitive data, and the provider's docs point to HashiCorp's "Manage sensitive data" page at https://developer.hashicorp.com/terraform/language/manage-sensitive-data for how to protect them.